**Finding the thing that just finished**

Marisol runs a small bakery wholesale business and is building an agent to summarize her orders. Each time a step completes, she wants to look at the result in her browser without digging through menus or asking where it went.

She is using launch-your-agent, a Claude Code skill in the anthropics/launch-your-agent GitHub repository that helps a founder build on Claude Managed Agents. Its API reference file, `cma-api.md`, tells Claude to paste links to the Console, the web interface at platform.claude.com, proactively whenever something is ready to review. Marisol shouldn't have to ask.

The file also says which link to give. Deep links work, so Claude is told to link the specific object that just became reviewable, such as the new agent, session or deployment, and not only the list page that contains it.